`reply_broadcast` is an option that makes a Slack thread reply also post to the channel. The `slack-messaging` skill, part of the partner-built Slack plugin in the anthropics/knowledge-work-plugins repository, limits its use to a single condition: the reply must contain information that everyone needs to see. The rule appears among the skill's guidelines on thread versus channel etiquette.